Priya, a backend engineer, is reviewing a spreadsheet agent that a teammate demonstrated. She wants to read the files that give the agent its Excel know-how, but the top level of the agent folder shows her sample CSV files, a Python template and a dependency list, and none of those seems to be it.

The agent is the Excel demo agent in the anthropics/claude-agent-sdk-demos repository, a Claude Agent SDK demo kept in `excel-demo/agent`. It has access to the xlsx skill, the set of files that provides its spreadsheet abilities. Those files are located in `.claude/skills/xlsx/` inside the agent folder. That directory is where Priya should look, and it is also where she will find the skill's formula recalculation script, at `.claude/skills/xlsx/recalc.py`.